Even a scripted setup of Google Cloud customer-owned storage for Enterprise Frontier Safeguards (beta) includes a visit to the Claude Console, because the Console supplies the Terraform file. Check that you are working in the Anthropic organization that registered the bucket via the Admin API. On its Data retention page, choose **Organization**, then **Finish setup** next to your bucket, then **Terraform**. The dialog asks for the project's ID. Prepare an empty folder, and save the download there: it is named `customer-bucket-setup-gcs.tf`.